**Q: With the Enginy plugin for Claude, I assume I only learn what an import costs in credits after it has run. Is that right?**

No. According to its Claude marketplace listing, the Enginy plugin shows credit estimates before an import, so the estimated cost is visible first. The listing also covers the period after a campaign launches, when it says the plugin tracks replies. It adds an instruction about cold email, meaning email sent to prospects you have not been in contact with: "Include an unsubscribe option in every cold email and honor opt-outs." So the plugin offers estimates before import and reply tracking after launch, and its listing asks that recipients always get a way to unsubscribe.